Lawyers differ in their areas of expertise and focus, so Anthropic has designed Claude plugins aligned to more specific practice areas, among them Commercial Legal, Corporate Legal, Employment Legal and Privacy Legal. According to Anthropic's legal industry guide, these packages of skills, subagents and connectors go further than the company's initial legal plugin, which it released in early 2026.